Go programmers who wanted an official way to call the Claude API from their language got a first version on December 17, 2024. That initial release was an alpha, and it appeared on the same day as the alpha of the Java SDK. The library is Anthropic's Go SDK, published at github.com/anthropics/anthropic-sdk-go.